**Tracking changes to our parent organization**

*We have several organizations under one parent. How do I see when one joins or leaves, and when somebody is given admin rights at the parent level?*

The Compliance API activity feed (`GET /v1/compliance/activities`) has types for each. `parent_organization_child_attached` means an organization was attached to a parent, and `parent_organization_child_detached` means one was detached from its parent.

For admin rights, `parent_organization_member_updated` is recorded when a parent-organization admin role is granted to a user or changed, so a new grant counts as "updated". `parent_organization_member_removed` means that such a role was taken away from a user. Changes to the parent's settings appear as `parent_organization_settings_updated`. All five work as values of the `activity_types[]` filter.